A media company has two products under one Claude organization: a subtitle editor that the team keeps in the US and a trivia bot that could run anywhere. The old company-wide switch forced both into the US, and an engineer wants finer control.

That switch was the legacy global routing opt-out, an organization-level setting that restricted all requests to US-based infrastructure. Claude Platform's data residency controls replace it with two mechanisms. Per-request control uses the `inference_geo` parameter, set to `"us"` or `"global"` on each API call to Claude 4.6 and later models. Workspace controls use `default_inference_geo` and `allowed_inference_geos` in the Console, enforcing a geo policy across all keys in a workspace. She could restrict the subtitle editor's workspace to `"us"` and let the trivia bot's workspace allow `"global"`.